Teams that want their Go application to adopt a newer Claude API version do so by changing the SDK they depend on. Requests from the Anthropic Go SDK stay on the API version that was current when the installed major version came out. Reaching a newer one, such as `2026-10-21` with version 2.0.0 at module path `github.com/anthropics/anthropic-sdk-go/v2`, means upgrading to a new major version of the SDK.